**`credential_host_restricted` when allowing a blocked host**

On a domain entry request, `credential_host_restricted` means you tried to allow a host that your organization blocks with an entry the Claude Tag API can't change. A read-only entry is one example; an entry in a Bundle that the API can't change is another. Drop the host from the request, or change the block entry in claude.ai. Ask your Anthropic account team when claude.ai doesn't list it. The API is a beta for Claude Enterprise organizations only.